**For the Code Modernization plugin I've denied `Edit(/legacy/**)`. My understanding is that this blocks the Write tool as well, so I don't need a second rule. Correct?**

Correct. The README of the Code Modernization plugin for Claude Code explains that file writes are matched through the `Edit` permission rule, so this entry in the workspace's `.claude/settings.json` covers the `Write` tool too:

```json
"deny": ["Edit(/legacy/**)"]
```

Adding a `Write(path)` rule would accomplish nothing, because such a rule is never consulted. Keep the leading `/` in the pattern: it anchors the rule at the workspace root.